**Connector toggles in the chat + menu**

The **+** button in Claude's chat interface lists connectors under **Connectors** or **Plugins**, each with a toggle that turns it on or off. As a security precaution for custom connectors (remote MCP servers added by URL), users should turn off the connectors they aren't using. Outside a project, switching a connector off also keeps it off in new chats until it's turned back on.